**What's a quick manual test that async tools are working in my session?**

Trigger a slow tool and send a `user.message` before you return the result. With async tools on, a Claude Managed Agents (beta) agent can reply while the call is still open. One possible order, with the status events left out and `E1` as the ID of the call's event:

```text
agent.custom_tool_use      E1, deploy
user.message               "While that runs, draft the release note."
agent.message              the draft
user.custom_tool_result    E1
agent.message              the outcome of the deploy
```

The draft arrives ahead of the deploy's result here. Other orders are equally correct, so avoid writing a client, or an automated assertion, that depends on the `agent.message` coming before the call's result.